**`/System/Library/Filesystems/apfs.fs/Contents/Resources/apfs.util`**

`apfs.util`, found at this path on macOS, builds the `/mnt` link from the `mnt` line in `/etc/synthetic.conf` when run with `-t`, and no restart is involved. A self-hosted Claude Managed Agents worker relies on that link to mount memory stores (beta). Run it, then list the result:

```bash
sudo /System/Library/Filesystems/apfs.fs/Contents/Resources/apfs.util -t
ls -ld /mnt /mnt/memory
```

Correct output has a first line ending in `/mnt -> System/Volumes/Data/mnt` and a second line that names the worker's user as owner of `/mnt/memory`.